**launch-your-agent: polling a session's status**

The launch-your-agent skill, Anthropic's Claude Code skill for building on Claude Managed Agents, tells Claude to poll session status with Python rather than jq, because the system prompt embedded in the payload breaks jq. With the session response saved to `/tmp/sess.json`:

```bash
python3 -c "import json; d=json.JSONDecoder(strict=False).decode(open('/tmp/sess.json').read()); print(d['status'], [e.get('result') for e in d.get('outcome_evaluations',[])])"
```

Claude is told to run the first poll in the foreground and confirm that it parses before moving the loop to a background task, since a poller that errors silently looks like a run still in progress. The skill adds that runs of 8–10+ minutes are normal.